**Do I need to sanitize ticket text before returning it as a tool result?**

*Claude Messages API, async tools, Python. Any characters to escape?*

Escape angle brackets. In an application with async tools, where a slow call gets a `"running"` result and the outcome follows later, replace `<` with `&lt;` and `>` with `&gt;` in third-party text before you put it in a tool result:

```python
def escape_angle_brackets(text: str) -> str:
    return text.replace("<", "&lt;").replace(">", "&gt;")
```

Skip this step for text that Claude must see exactly, such as source code that it edits. Escaping is one of the practices that lower the risk of prompt injection without removing it, so approvals and checks for risky steps still belong in your own code.